**I keep hearing "beta header." What is that, and does picking an older model like `claude-opus-4-6` let me use vaults without one?**

A beta header is a value sent with a request to unlock experimental features and new model capabilities before they become part of the standard API. Changing models won't remove the need for it here. Vaults, the Claude Managed Agents feature for registering an end user's third-party credentials once and referencing them by ID, are in beta on every model, `claude-opus-4-6` included. The required value is:

```
managed-agents-2026-04-01
```

That one string applies whether your agent runs on an older model or a recent one such as `claude-sonnet-5-6`.